Data loss, with no alert from Anthropic, is the cost of deleting too soon from `slab/` or `media/` while retiring a customer-owned Amazon S3 bucket on Claude Platform in the Enterprise Frontier Safeguards (EFS) beta. Most objects disappear by themselves, and whatever remains can later be deleted with no version ID, ahead of the storage destination delete. The point to wait for is a few days past the end of the retention period for the last data sent there.